**User text in a Claude API tool loop: a text block after the last `tool_result`**

A text block placed after the last `tool_result` block is how an application passes on words its user typed while Claude was working. The block belongs in the same user message that carries the tool results, and it has to be added before that message is sent for the first time. On Claude models with preserved thinking, editing an earlier message can invalidate the thinking that follows it. One exception applies: if Claude's turn called a server tool that has no result yet, or used programmatic tool calling, the text waits for the next user message.